A device administrator pushed a marketplace allow list to every company laptop through MDM. A week later, a recruiter added a plugin marketplace from an unlisted Git repository in Claude Cowork without any refusal.

The lists were in the wrong place. A `managed-settings.json` file or MDM policy deployed to computers applies only to Claude Code on those computers. For wider reach, an Owner or Primary Owner sets `strictKnownMarketplaces` and `blockedMarketplaces` in the Claude Code managed settings in Organization settings.

Claude then checks the lists whenever someone adds a marketplace from a Git repository in Claude, Claude Desktop or Cowork. That covers marketplaces users add for themselves in Customize and those added for the whole organization in Organization settings > Plugins & skills. Claude refuses any repository the lists don't permit, except Anthropic-built marketplaces.